**Q: Can I still get the old MCP client in Claude Code by setting `MCP_SDK_GENERATION=v1`?**

The variable still does something, but it no longer gives you the old client. The v1 client for MCP (Model Context Protocol) was removed, so Claude Code 2.1.323 (November 12, 2026) changed `MCP_SDK_GENERATION=v1` to run the v2 MCP client in a compatibility mode. That mode uses the earlier handshake and relaxes the OAuth sign-in checks. With the value `v1`, then, you are running v2 code that keeps those two compatibility behaviors, not the original v1 implementation.